**I turned on Accept edits and figured Claude would stop asking entirely, but it still prompts for some terminal commands. Why? My teammate's cloud session barely asks at all.**

Accept edits (settings key `acceptEdits`) is a permission mode with a limited scope. In Claude Desktop's Code tab, it automatically accepts file edits plus common filesystem commands such as `mkdir`, `touch`, and `mv`. Outside a cloud session, Claude continues to ask before any other terminal command that isn't read-only. The mode fits when you trust the file changes and want to iterate faster.

Your teammate's experience differs because the cloud is more permissive: in most cloud sessions, Accept edits allows Claude to run most shell commands and make most file edits with no prompt.